**From displayed tool output to an interactive UI**

Text, images, resources and structured data are what a traditional Model Context Protocol (MCP) tool hands back for the host application to show in the conversation. A tool can go further and have an interactive interface appear at that spot in the chat. It does so by carrying a reference to the interface in its tool description, which tells the host what to render. This extension of the usual tool pattern is called MCP Apps.